# How to Administer the Claude Code Workspace

When an organization's members use Claude Code with their Claude Console accounts, their traffic runs in a dedicated Claude Platform workspace named **Claude Code**, apart from the organization's other API workloads. These steps cover what an admin does and what happens automatically.

**1. Let sign-in create the workspace.** Anthropic creates it the first time any member signs in to Claude Code with a Claude Console account, and that member is added to it. Each member who signs in afterward joins in the same way.

**2. Skip key distribution.** At sign-in, Claude Code mints an API key for that user inside the workspace. The Console does not let you create keys there by hand.

**3. Cap the rate-limit share.** Claude Code usage is rate-limited separately. To control how much of the organization's limits it may take, open Rate limits in the Claude Console (`platform.claude.com/spending/rate-limits`) and set a cap.

**4. Set spend limits for individuals.** Per-user monthly spend limits are supported in the Claude Code workspace and in no other workspace.

**5. Remove people who should lose access.** A Claude Code key depends on its owner's membership. Once the owner is removed from the workspace or from the organization, the key stops working. A workspace key does not behave this way.

**6. Don't archive the workspace to cut off one person.** Archiving it disables Claude Code sign-in through Console billing for everyone in the organization. For a single departing engineer, the removal in step 5 ends that engineer's key.